**Identity Assertion in MCP Enterprise-Managed Authorization**

The Identity Assertion is what the enterprise identity provider (IdP) issues when a user logs in to a Model Context Protocol (MCP) client. It takes one of two forms: an OpenID ID Token or a SAML assertion. A client that implements the Enterprise-Managed Authorization extension must support single sign-on (SSO), so that users authenticate to it through the enterprise IdP, and it must save the assertion. The client uses the saved assertion later, when it asks the IdP for an Identity Assertion JWT Authorization Grant (ID-JAG).